**Q: A colleague mentioned the What If the Refiner Built This plugin for Claude. I assumed from the name that it's for designing new things from scratch. Is that right?**

No, its listing on the Claude marketplace describes a different job. What If the Refiner Built This, a plugin by Lex from SigmaStudioz, starts from something that already works. Its stated aim is to make that thing "quicker, clearer and harder to get wrong for the person who uses it." The listing also describes a review function: when you ask to have the Refiner take a look, the plugin gives what it calls a plain-verdict review. Both parts are delivered through the plugin's one skill, `what-if-the-refiner-built-this`.